At orientation, a skeptical student asks the director of a consumer protection clinic why she should write up every phone call when she already has classes and several cases.

The `/client-comms-log` skill in Claude for Law School Clinics, Anthropic's legal-clinic plugin, gives four reasons for a law school clinic to keep a client communications log, and the director can cite each:

1. **Malpractice defense.** A dated entry answers a client's claim that nobody told them something.
2. **Continuity at handoff.** Next semester's student reads the log instead of asking the client the same questions again.
3. **Supervision visibility.** The log shows patterns that individual students might not flag on their own.
4. **File retention.** Clinics have obligations to maintain complete client files, and communication history is part of them.

The skill records each contact as a dated entry in a per-case, append-only log.